**One more pass for a self-paced `/loop`**

An interactive self-paced `/loop` in Claude Code can finish its second or a later iteration and have nothing scheduled afterward. To have the loop run once more in that situation, turn on the environment variable `CLAUDE_CODE_LOOP_KEEPALIVE` by giving it the value `1`. A shell assignment lasts for that terminal session, while an entry in `~/.claude/settings.json` applies every time `claude` runs:

```json
{
  "env": {
    "CLAUDE_CODE_LOOP_KEEPALIVE": "1"
  }
}
```